The reference loop in the single agent loop kit, `reference_loop/loop.py`, is a small single agent loop to read and copy from. Four changes were made to it after both of the kit's real-model runs, and they were checked offline only. A write gate is required when a tool writes. Subagent tokens count against the budget. A batch of tool calls is capped. An answer that the loop's optional verifier rejects twice is withheld.